`/deep-research <question>` is the built-in workflow bundled with Claude Code, a workflow being a script that orchestrates many subagents in the background. It fans out web searches on the question across several angles, fetches and cross-checks the sources it finds, and votes on each claim. It returns one cited report with the claims that didn't survive cross-checking filtered out. The WebSearch tool must be available. Workflows run on paid plans (Pro enables them in `/config`), Anthropic API access, Amazon Bedrock, Google Cloud's Agent Platform and Microsoft Foundry.